**A four-minute pilot and a 50-case eval**

Five pilot cases of a Claude app's eval took four minutes from start to finish. The full set has 50 cases, so scaling by `(pilot wall-clock) × (N cases / M pilot cases)` gives 4 × (50 / 5), or about 40 minutes. Intuition plays no part in that number. It fills the Z slot of the line that sums up the planned run: "N cases × R reps on `<model>`, ~Z minutes".